**From build to first video: a timeline of Zoom Video SDK Windows pitfalls**

The Zoom plugin for Claude includes a troubleshooting guide for the Zoom Video SDK on Windows. Its common problems can be arranged in the order an app meets them.

*Build.* The guide's checklist traces build errors to include order or missing headers. An abstract class error comes from missing delegate methods, the callback methods that the app must implement.

*Run.* A "DLL not found" error means the DLLs were not copied. Copying the SDK's `bin\` folder to the output directory fixes it.

*Join request.* The guide says to set `context.audioOption.connect = false;` during the join, leaving audio to be connected in a callback.

*Waiting for callbacks.* `joinSession` can return success while `onSessionJoin` never fires. The cause is a missing Windows message loop, and the remedy is a loop that calls `PeekMessage(&msg, NULL, 0, 0, PM_REMOVE)`, passes each message to `TranslateMessage(&msg)` and `DispatchMessage(&msg)`, and then calls `Sleep(10)`.

*Session joined.* An app with no audio after joining has not connected audio. It should do so here:

```cpp
void onSessionJoin() override {
    sdk->getAudioHelper()->startAudio();
}
```

*A user joins.* `onUserJoin` is too early to subscribe to video. When `subscribeWithView` returns error 2, the video was not ready at the time of the call.

*A user's video status changes.* `onUserVideoStatusChanged` is the place to subscribe. The app calls `user->GetVideoCanvas()->subscribeWithView(hwnd, ...)` only when `user->GetVideoPipe()->getVideoStatus().isOn` is true.